On a new laptop, a mobile developer named Tomás finds that he can't sign in to his team's ticket tracker from Claude Code. The settings are the same ones that worked on his old machine, yet `claude mcp login <name>` reports "This server's URL is missing or not a valid URL, so sign-in can't start."

The tracker is connected as a remote MCP server, and Claude Code won't begin its OAuth sign-in while the configured `url` fails to parse as a URL. There are two fixes. Tomás can set the entry's `url` to the server's real endpoint where the server is configured. If the entry uses a `${VAR}` reference, a placeholder that names an environment variable, he can set that variable instead. His entry does use one, and he never set it on the new laptop. After either fix, he runs the sign-in again.